**Worked example: from user interviews to a revised roadmap with the Product Management plugin**

Consider a product manager who has added the Product Management plugin from the Claude marketplace. She has finished a round of user interviews, collected survey responses, and suspects that her roadmap needs a new order. The scenario is illustrative, and it uses three of the plugin's slash commands.

Before starting, she connects her tools. The plugin's listing recommends linking a project tracker, chat, a knowledge base, design tools, analytics, and user feedback platforms via MCP (the Model Context Protocol, which connects Claude to outside tools) "for the richest experience."

Her first step is research:

```
/synthesize-research
```

This command converts interview notes and survey data into structured insights, so both of her inputs are covered.

With the insights in view, she turns to the plan:

```
/roadmap-update
```

Planning and reprioritizing a roadmap are both jobs for this command. Her team sorts its work into Now/Next/Later, which is one of the supported formats. A team that organized its roadmap by quarterly themes, or aligned it with OKRs (objectives and key results), would find those formats supported as well.

Last, she has to tell people what changed:

```
/stakeholder-update
```

Updates from this command are tailored to executives, engineering, or customers. Since both her leadership and her engineers need to hear about the new priorities, she generates one update for executives and a second for engineering.